A session's `stop_reason` in Claude Managed Agents is missing from two places where developers tend to look. The webhook body does not include it, and the session object has no such field, so fetching the session after a webhook will not reveal it. The value is obtained by listing the session's events. After a `session.status_idled` webhook, check the latest `session.status_idle` event, whose `stop_reason` is `budget_reached` when the session paused at its budget.